Once a Claude Managed Agents session exists, an instruction such as "Review the auth module" reaches the agent as an event. Wrap the words in a `text` block, place the block in a `content` list, and set the event's type to `user.message`. Python code then submits it, together with the session's ID, through the beta method `client.beta.sessions.events.send`.

```python
message = {
    "type": "user.message",
    "content": [{"type": "text", "text": "Review the auth module"}],
}
client.beta.sessions.events.send(session_id=session.id, events=[message])
```